# Troubleshooting: the telemetry destination test returned 200, but no span arrived

**Symptom.** A call to the Claude API endpoint `POST /v1/organizations/telemetry_destinations/{destination_id}/test` came back with HTTP 200, yet the destination shows no span named `anthropic.test`.

**Cause.** A 200 from this endpoint is not proof of delivery. The endpoint uses that status whether or not the destination answered with a 2xx.

**Check `result.type`.** The value `success` means that the destination gave the test span a 2xx answer. The value `failure` means that the span was not delivered, and the `error` string beside it says why:

```json
{
  "result": {
    "type": "failure",
    "error": "HTTP error (status 403)"
  },
  "type": "telemetry_destination_test"
}
```

**Read `error`.** The message includes the HTTP status code when the destination returned one, as in `HTTP error (status 403)`. Other examples are `timeout` and `TLS failure`. The format matches the destination's `delivery_health.last_error` field.

**Know what the message omits.** The `error` string never carries the destination's response body, a header value, a network address or TLS details. A `TLS failure` message therefore names the kind of problem without describing it, and a 403 arrives without whatever explanation the destination put in its response body.

**Remember that there was one attempt.** The Claude API sends `anthropic.test` a single time, with the destination's registered headers, and never retries it. A `timeout` reflects that one attempt. To get a second reading, send another test request after waiting 10 seconds.